A game studio generates quest dialogue for non-player characters and hasn't yet chosen where to call Claude from. Quick generation matters during playtests, so the technical director asks whether that requirement narrows the choice.

Fast mode, which yields up to 2.5x higher output tokens per second at premium pricing, is stable on four platforms: the Claude API, Claude Models on Google Cloud (Anthropic managed), Claude Models on Google Cloud (Google managed) and Microsoft Foundry.

That list describes the feature as a whole, and support still differs by model. Claude Opus 5.6, for instance, has fast mode on the two Google Cloud platforms. Before setting the speed, the studio confirms two things for its model and platform pair: that fast mode is offered there, and whether the `fast-mode-2026-02-01` beta header is needed. On Microsoft Foundry, requests go to a `-fast` model deployment and leave out `speed`.